**Sometimes the JSON I pull from a Claude Opus 5.6 structured outputs response stops midway, though the response has more content after it. What am I reading wrong?**

Probably the wrong block. A response can contain several `text` blocks, and on Claude Opus 5.6 an earlier one can hold unfinished JSON. Parse the last `text` block, and only when the stop reason is `end_turn`.

Two related fixes belong in the same code. In the Python and TypeScript SDKs, `client.messages.parse()` can raise a JSON error, so catch it. Also read values by key rather than by position, because optional fields can come in any order, and so can all fields in the input of a strict tool.